Skill content scanning is an option that Claude Enterprise organizations can turn on for custom Agent Skills, the packages of instructions and resources that an organization creates to extend Claude. It applies to custom Skills uploaded in claude.ai and in Claude Cowork. Two upload paths fall outside it: Skills uploaded through the Skills API (the `/v1/skills` endpoints) and Skills uploaded through the Claude Console are not scanned.